**When to write a `plugin.json` for a Claude Code plugin**

`plugin.json`, the optional manifest of a Claude Code plugin, is worth writing in four situations. The first is when the plugin should carry metadata such as a version, author or description. The second is when a component is kept outside its default directory. The third is when the plugin uses `userConfig`, the values Claude Code prompts the user for. The fourth is when a component is defined inline, written directly in the manifest.